A mining company's platform team is sizing its on-call rotation for a geology-report assistant and wants to know what it may have to promise when joining the safeguards beta. Before a company accepts the terms for Enterprise Frontier Safeguards (EFS) on Claude Platform, the Verification Portal can ask it to confirm that it will:

- respond to Anthropic's alerts within 48 hours and report back within 7 days;
- use phishing-resistant multi-factor authentication;
- for **Internal use**, separate traffic with workspaces within 2 weeks;
- for **Customer use**, separate traffic with user profiles before serving customers.

Only the company's own geologists use this assistant, so it is **Internal use** and the 2-week workspace deadline applies. If any requirement is unclear, the team asks its Anthropic account team or support what it covers before accepting.